Two `--set` options, added to the server's `helm upgrade` command, start autoscaled servers that were stopped for an upgrade, rollback or restore of self-hosted Claude Managed Agents on Kubernetes:

```bash
--set server.autoscaling.enabled=false --set server.replicas=2
```

They switch autoscaling off and request two replicas. If the run fails, retry with both options still in place. After the servers are ready, run the command again with the options removed, which restores autoscaling and briefly lowers the server count to one. A conflict reported by Helm calls for the fix for `.spec.replicas` conflicts.